**A 400 error when updating an `idle` session's agent**

If an update to `tools` or `mcp_servers` on a Claude Managed Agents session comes back with a 400 error although the session is `idle`, one cause is a workflow run that has not ended. Paused runs count just as running ones do. A `user.interrupt` event will not help, since an interrupt does not end a run. Either let all runs end, or ask the agent in a `user.message` to stop them. The beta header is `managed-agents-2026-04-01`.